# Four AWS bookmarks for teams running Claude on Amazon Bedrock

Several details of Claude on Bedrock's `bedrock-runtime` endpoint are looked up or changed on AWS pages. Each bookmark below is paired with the questions it settles.

**AWS Console > Bedrock > Model Access.** This is where an account requests access to Anthropic models.

**AWS documentation on model availability by region.** Anthropic models aren't offered uniformly across AWS regions. This page has the latest information on which are offered where.

**AWS's Anthropic model cards.** A card answers two kinds of question:

- *Which string calls the model here?* The card lists the model's inference profile IDs (a routing prefix joined to the base model ID) and the regions where each works. It may also show regions that accept the base model ID with no prefix. Because AWS adds prefixes during a model's life, a card and Anthropic's prefix table can disagree.
- *How is retention turned on for Claude Opus 5.6?* An account that neither Anthropic nor AWS has confirmed for zero data retention can run this model only in a mode that retains prompts and responses, such as `aws_review`. With retention off, Bedrock rejects its requests, and the model's card has the instructions for enabling 30-day retention. With retention already on, for instance for Claude Fable, Claude Opus 5.6 data is retained too.

**Amazon Bedrock's model lifecycle page.** The current retirement date of any model on Bedrock is published here. On a partner-operated platform the partner sets lifecycle dates, so a date taken from the Claude API schedule may not apply to the same model on Bedrock.